**Q: A teammate claims the sandbox rules only look at API keys, so any other credential type slips through. True?**

That's mistaken. In Claude Managed Agents (beta, header `managed-agents-2026-04-01`), changing the credential doesn't rescue a restricted call made from a `limited` cloud sandbox:

- **Claude API access tokens** fail in exactly the cases where API keys fail.
- **Other Claude credentials from another organization** (one that isn't the session's) fail on every listed call.
- **Self-hosted worker credentials** are caught too when the worker runs inside such a sandbox. The worker sends its tool results as session events, so the session-events rule applies: 400 for the session's organization, 400 or 403 for another organization.

The session-events error reaches sandboxes in stages from December 14, 2026.